Hana, a team lead, needs to add one new teammate to her Anthropic organization from a terminal and would rather not write a program for a single request.

One curl command to the Claude API's Create Invite endpoint, a beta organization endpoint, does it. With her key stored in the `ANTHROPIC_API_KEY` environment variable, she runs:

```bash
curl https://api.anthropic.com/v1/organizations/invites \
    -H 'Content-Type: application/json' \
    -H 'anthropic-version: 2026-10-21' \
    -H "Authorization: Bearer $ANTHROPIC_API_KEY" \
    -d '{"email": "user@example.com", "role": "user"}'
```

The key travels as a bearer token in the `Authorization` header, and the JSON body supplies the required `email` and `role`. The `user` role is accepted by Console, API and Claude Enterprise organizations alike. A 200 response returns the invite object, including its `id` and `status`.